**Seeing how a Bedrock-backed Claude Code gateway fits together on AWS**

A team that manages its own AWS infrastructure and wants Claude Code traffic to reach Amazon Bedrock through one private endpoint can study a reference build before designing its own. That build runs the gateway container on either Amazon EKS or Amazon ECS on AWS Fargate and forwards model requests to Bedrock. It should not be mistaken for a supported production deployment: it demonstrates one way to run things and needs adapting to each environment. This reference build is the AWS example deployment of Claude apps gateway.